To scan every file that Claude writes or edits in Claude Code with an MCP tool, the tool needs to learn which file changed. That path is in the hook's JSON input, and a string such as `"${tool_input.file_path}"` pulls it out through `${path}` substitution. Such strings are placed in the `input` field of an `mcp_tool` hook, here one on `PostToolUse` that calls `security_scan` on `my_server`:

```json
{"hooks": {"PostToolUse": [{"matcher": "Write|Edit", "hooks": [{"type": "mcp_tool", "server": "my_server", "tool": "security_scan", "input": {"file_path": "${tool_input.file_path}"}}]}]}}
```